# Review: a team runbook for Claude Code and Chrome on Windows

A teammate submitted this runbook for developers who use Claude Code on Windows with the Claude in Chrome extension:

```text
1. EADDRINUSE: reinstall the extension.
2. Native messaging host crashes on startup: run /chrome.
3. "Receiving end does not exist": reinstall Claude Code.
4. Tools gone after idle time: select "Reconnect extension" until they return.
```

**Line 1: change.** EADDRINUSE signals a named pipe conflict, meaning another process holds the same named pipe. Restart Claude Code and close any other Claude Code sessions that might be using Chrome.

**Line 2: change.** When the native messaging host crashes at startup on Windows, the step to try is reinstalling Claude Code, because that regenerates the host configuration.

**Line 3: change.** This message appears when the extension's service worker has gone idle. Running `/chrome` and selecting "Reconnect extension" is the fix, so lines 2 and 3 have their remedies swapped.

**Line 4: add a version condition.** The action is correct, but before Claude Code v2.1.290 "Reconnect extension" didn't restart a failed connection. Anyone on an earlier version whose browser tools don't return needs to update.

Suggested revision:

```text
1. EADDRINUSE: restart Claude Code; close other sessions using Chrome.
2. Native messaging host crashes on startup: try reinstalling Claude Code.
3. "Receiving end does not exist": /chrome, then "Reconnect extension".
4. Tools gone after idle time: /chrome, then "Reconnect extension".
   If they don't return and the version is before v2.1.290, update Claude Code.
```

The runbook should also state that Chrome integration isn't supported on Windows Subsystem for Linux (WSL).